**I believe the Claude Code Base Action uses Node 18 unless told otherwise, and that the version is changed with an env var rather than a `with:` input. Have I got that right?**

Yes on both counts. The Claude Code Base Action (`anthropics/claude-code-base-action`) reads its Node.js version from the `NODE_VERSION` environment variable, whose default is '18.x'. Example values are '18.x', '20.x' and '22.x'. You can set the variable in the step's `env` block, which sits beside the `with` block that holds the action's inputs. This step selects Node.js 20:

```yaml
- name: Run Claude Code with Node.js 20
  uses: anthropics/claude-code-base-action@beta
  env:
    NODE_VERSION: "20.x"
  with:
    prompt: "Your prompt here"
    anthropic_api_key: ${{ secrets.ANTHROPIC_API_KEY }}
```